Two surfaces are planned for a cycling gear retailer. A chat widget shows Claude's web-researched answers word for word, and a weekly email blends those answers with copy from the marketing team. The developer asks whether source links are needed on both.

Claude's web search tool treats the cases differently. When API outputs are displayed directly to end users, as in the widget, citations to the original source must be included. On the Messages API, citations are always enabled for web search, and each `web_search_result_location` supplies a `url`, a `title` and up to 150 characters of `cited_text` to render.

The email modifies the outputs before display, a category that includes reprocessing them or combining them with the retailer's own material. There, citations are displayed as appropriate based on consultation with the retailer's legal team. The email pipeline can carry citation data through each step so that it remains available.